A generation of 250K tokens exceeds the 128K that Claude Opus 5 can output on the synchronous Messages API, yet it fits under a 300k ceiling available in beta. That ceiling applies on the Message Batches API, for Claude Opus 5.5, Opus 5, Opus 4.8, Opus 4.7, Opus 4.6, Sonnet 5.5, Sonnet 5, Sonnet 4.6, and Haiku 5.5. Reaching it requires the `output-300k-2026-03-24` beta header.